**Welcome note for a new engineer: why our Claude agents carry a token budget**

You'll soon notice that our longer jobs on the Claude API send a `task_budget` setting. Here is the background.

Picture an agent on `claude-opus-5-6` reconciling two inventory systems. It queries one system, compares records, queries the other, chooses what to check next, and repeats many times before it writes its answer and waits for a person to reply. All of that work is one agentic loop. The outcome we want to avoid is a loop that is cut off in the middle of an action.

Task budgets, a beta feature of Claude Platform, target that outcome. We state an advisory number of tokens for the entire loop. The server then places a countdown marker throughout the conversation, showing the model how many tokens the current loop has left. The number moves when the model produces thinking, tool calls or output, and it also moves when the model processes tool results. With that signal, `claude-opus-5-6` prioritizes its remaining work and closes gracefully, for instance with a summary of findings or a progress report.

Reach for a budget when one of these is true:

1. The task has a long horizon, and you want the model to regulate its own token spend.
2. Each task has a predictable cost or latency ceiling that we must enforce.
3. A graceful finish near the budget matters to you.

The best candidates are workflows like the one above, with multiple tool calls and decisions ahead of the final output.

You'll see `effort` in the same requests. That parameter sets how thoroughly Claude reasons about each step, while the task budget caps the total work across the loop. They are complements, so a request can set both.